**Chunking as an iterative process**

Choosing a chunking strategy, the method for dividing documents into pieces in a RAG (Retrieval Augmented Generation) pipeline with Claude on Google Cloud's Vertex AI, is often an iterative process. The recommended sequence is to start with a simple approach, test it on the specific documents and use cases involved, and then refine it based on the results. The best strategy is the one that works reliably for the particular data and requirements.